**Our research agent on `claude-sonnet-5-5` chains a dozen tool calls while users stare at a spinner. I'd like one line per step, minus the reasoning. Does Claude Platform have something for this?**

Yes, progress updates fit both needs. They're intended for agent interfaces that fall silent through long runs of tool calls, and for apps that want a status line at each step while keeping reasoning off the screen. Each update is a brief note for the viewer on what was found and what comes next.

Claude Sonnet 5.5 is a supported model. On the Messages API, set `thinking.display` to `"updates"` and send the `thinking-display-updates-2026-08-18` beta with every request, as the setting is in beta. An update can be skipped or arrive as a text block, so don't count on one for every step.